**Which Java SDK version handles enrollments in Academy**

A developer who wants to work with enrollments from Java code needs Anthropic Java SDK 3.26.0 or later. That version came out on 2026-12-21, three days after 3.25.0 and one day before 3.27.0. Among its API features was new support for the resource called Academy enrollments.